An HTTP 409 from a conditional memory deletion on the Claude API means that the hash sent with the request differed from the memory's current `content_sha256`, so the memory was left in place. A caller asks for this check by passing the hash it expects, as 64 lowercase hexadecimal characters, in the optional query parameter `expected_content_sha256` of the beta Delete a Memory endpoint. Deletion goes ahead only when the two values are equal.